**I figured newer Claude models would all have `eu` routing on Bedrock and only old ones would lack it. True?**

Age doesn't predict it. In Anthropic's table for Amazon Bedrock, six models have no `eu` prefix: Claude Opus 5.6, Sonnet 5.6, Fable 5.1, Fable 5, Mythos 5.1 and the deprecated Opus 4.1. Every other model in the table has it.

That puts Claude Fable 5.2, Mythos 5.2, Opus 5.5 and Sonnet 5.5 on the supported side, and the deprecated Claude Opus 4.5 too. `eu.anthropic.claude-fable-5-2` is a listed inference profile ID, for instance, although Claude Fable 5.1 takes only `global` and `us`. The prefix sets where AWS routes the request through cross-region inference. AWS adds prefixes during a model's life, so check its Anthropic model cards as well.